Before Claude changes a vocabulary deck, a flashcard app shows teachers a preview of the text about to be written. The preview works for new decks but comes up blank for added cards and corrected spellings, because the code reads the same field every time.

Claude's text editor tool (`str_replace_based_edit_tool`) names its text parameter differently for each command that changes files. New files made with `create` arrive in `file_text`. Text added with `insert` arrives in `insert_text`. A `str_replace` edit carries two strings: `old_str`, the text being removed, and `new_str`, its replacement. This Python function picks the right field from the `input` of the `tool_use` block:

```python
def preview(tool_input):
    command = tool_input["command"]
    if command == "create":
        return tool_input["file_text"]
    if command == "insert":
        return tool_input["insert_text"]
    if command == "str_replace":
        return f"- {tool_input['old_str']}\n+ {tool_input['new_str']}"
```